**`outputs/`, `timing.json`, `grading.json` and `benchmark.json`**

These four names appear in the workspace where Agent Skills eval results are stored. Each `with_skill/` and `without_skill/` directory has `outputs/` for files produced by the run, `timing.json` for tokens and duration, and `grading.json` for the results of assertions (pass/fail checks). `benchmark.json` contains aggregated statistics and sits at the `iteration-N/` level, where one directory covers one pass through the eval loop.

```
iteration-1/
├── eval-top-months-chart/
│   └── with_skill/
│       ├── outputs/
│       ├── timing.json
│       └── grading.json
└── benchmark.json
```